**Where did the Linear example for Claude Managed Agents go? The cookbook folder is just a README now.**

It moved to a different repository. The Linear × Claude Managed Agents example used to live in anthropics/claude-cookbooks under `managed_agents/linear`. Its home is now the Claude Quickstarts repository, anthropics/claude-quickstarts, in the folder `managed-agents/linear`:

```
https://github.com/anthropics/claude-quickstarts/tree/main/managed-agents/linear
```

Watch the spelling of the path, since the old folder name uses an underscore (`managed_agents`) and the new one uses a hyphen (`managed-agents`). Claude Managed Agents is Anthropic's hosted runtime for stateful, tool-using agents, and this example is a bridge between that runtime and Linear.